**Review comments on a draft email procedure for self-hosted Claude Managed Agents (Docker Compose)**

A colleague drafted this procedure for sending risk detection alerts by email from a self-hosted Claude Managed Agents server, a product whose access is requested from the Anthropic account team.

```text
1. Turn on risk detection for the agents.
2. List both teams in mail.recipients; each gets its own message.
3. In .env: CMA_MAIL__PASSWORD=tide'pool
4. Restart whenever convenient.
5. Test one address.
```

**Line 1.** Move this to the end. Email is set up once on the server (settings file, then `CMA_MAIL__PASSWORD`, then restart), and risk detection is turned on after that.

**Line 2.** The description is wrong. One email reaches all addresses in `mail.recipients`, and the recipients can see one another. Also set `console.url`, for instance `https://cma.example.com`, since the links in the alerts use it.

**Line 3.** The value needs single quotes around it, and the inner quote needs an escape:

```text
CMA_MAIL__PASSWORD='tide\'pool'
```

Add a warning that a password can't end with a backslash or have one right before a single quote.

**Line 4.** Mention the cost: restarting fails a check that is in progress. After the restart, search the startup log for `risk detection digest email: on` to confirm that the settings are in use.

**Line 5.** Test all of them. The `check-mail` subcommand of the `cma-server` binary takes `-config /etc/cma-server/config.yaml` and `-to` with an address, sends a test email, and reports whether the SMTP server accepted it. Repeat it for every entry in the recipients list.